**Live chat-style assistant or background pipeline: where does Claude Fable 5.2 fit better?**

Anthropic recommends Claude Fable 5.2 for work where nobody needs frequent updates, because the model does well on long-running asynchronous tasks. The background pipeline matches that description.

Interactive use can be improved with two combined techniques. One is a reminder that your harness appends as a turn-scoped system message after several silent tool-calling steps (beta, `mid-conversation-system-clear-at-2026-08-21` header, on platforms with mid-conversation system messages). The other is system prompt text asking for an opening line, brief updates and a closing recap. Even with both in place, expect Claude Fable 5.2 to run several tool calls between one update and the next.